Outcomes in Claude Managed Agents (beta), the feature that has an agent iterate toward a defined end result, are not eligible for Zero Data Retention (ZDR). One exception exists: self-hosted Managed Agents under Legacy ZDR. A Managed Agents session is a stateful resource, and its transcript stays stored until you delete it.